A front-end developer learns that the company's shared buttons, menus and forms are all getting a new look, and he is the one who must update them. He wants to know whether an AI coding tool has handled a job of that size. One team at Delivery Hero used Claude Code for a comparable task, overhauling a design system across 100 UI (user interface) components. According to a Claude customer case study, the work would have taken an engineer at least a week, and Claude Code finished it in minutes. At Delivery Hero, Claude Code supports engineers in exploratory work, including experiments with design approaches, alongside the company's autonomous agent Herogen. The week-versus-minutes comparison is the case study's report of a single Delivery Hero team's project.